The mechanism probe in `/claude-api hillclimb`, a workflow that improves a Claude-powered app against a fixed eval, is run once, before any score is believed. Its subject is whatever the score depends on: a memory store the agent writes to, a tool it should call, or a file it should read. The probe must show that this mechanism takes effect end-to-end. One form writes a value and reads it back through the same path the eval uses. Another confirms that the tool really appears in the agent's tool list.